**Newbie here, and the effort options on Claude Opus 5.6 overwhelm me a bit. What's a sensible process for choosing one?**

Begin with `medium`, which is also the default on Claude Opus 5.6. Effort is set in a Messages API request through `output_config.effort`. Collect some tasks from your own application, run them at `medium`, and then run them again at several other levels, such as `high` or `xhigh`. Compare three things across the runs: quality, cost, and latency.

The testing matters because a given level doesn't mean the same amount of thinking on every model. A level that suited another Claude model tells you little until you have measured it on Claude Opus 5.6 with your own work.